**Q: My Claude Code mod bumps a counter on every tool call and displays it on screen. How do I tell Claude Code the number changed so it redraws?**

Call `$.ui.invalidate('ui.render')` right after you change the value. That method belongs to `$`, the mods API passed to every hook (event handler) in a mod, and it asks Claude Code to draw the interface again. In JavaScript, with `calls` declared at the top of the hooks module:

```javascript
on('tool.call', async ($, e, next) => {
  calls += 1
  $.ui.invalidate('ui.render')
  return next(e)
})
```

The `tool.call` hook runs each time Claude is about to use a tool. It increments the count, requests a redraw so the new count shows, and returns `next(e)` so the tool still runs. Mods are Claude Code plugins, and you should use v2.1.287 or later.